# Troubleshooting: misread key and human review rules in Workspace Policy activities

These entries concern `org_workspace_policy_updated` activities, which the Claude Compliance API returns from `GET /v1/compliance/activities` when an organization updates its Workspace Policy. The `external_key` and `human_review` fields describe rules for Workspaces that retain inference data, as the rules stand after the update.

**The activity says `"default": "disabled"`, yet a Workspace has human review on.**
Nothing is wrong. `default` accompanies a `human_review` value of type `optional`, under which a Workspace may have review on or off. It reports the policy's default setting as `"disabled"`, `"enabled"` or `"unspecified"`, and it neither restricts nor changes any Workspace.

**A report needs to show whether review is mandatory or forbidden.**
Read `human_review`'s `type`. Only `required_enabled` (review must be on) and `required_disabled` (review must be off) impose a state.

**A Workspace uses a key that is absent from `external_key_ids`.**
Under `required_specific`, a Workspace has two acceptable options: a listed customer-managed key, or a key bound to its user profile. The array contains only the tagged IDs of permitted keys that are not bound to a user profile, in order, so a profile-bound key can be allowed without appearing there.

**`external_key` has no list of IDs at all.**
Check the `type`. With `required_any`, a customer-managed key is required but any key is allowed. With `optional`, a Workspace does not have to have one. `external_key_ids` belongs to `required_specific` alone, where it is an optional field.

**A parser rejects `required_enabled` as an unknown type.**
It is probably applying the key rule's types to human review. `external_key` uses `optional`, `required_any` and `required_specific`, while `human_review` uses `optional`, `required_enabled` and `required_disabled`.